**Q: So the Research Only run of the anthropics/healthcare clinical-trial-protocol skill finishes. What then?**

A: Anthropic's skill has Claude display a "RESEARCH COMPLETE" message with four key findings: the number of similar trials found, the recommended pathway, the number of FDA guidance documents identified and the recommended study design. You then get two choices. The first is to continue with full protocol generation (steps 2-5), which sets `execution_mode = "full_protocol"` and starts from Step 2, since Steps 0 and 1 are already complete. The second is to exit and review the summary saved at `waypoints/research_summary.md`. On exit, the skill's message is "✓ Research summary saved. Restart the skill anytime to continue with protocol generation."